One minute, written as 60000 ms, is how long the Zoom plugin's example cache trusts a stored Zoom API GET result before fetching the URL again. Entries are keyed by URL in a `Map` and hold both the data and the time it was saved:

```javascript
const CACHE_TTL = 60000;  // 1 minute
cache.set(url, { data, timestamp: Date.now() });
```

Caching GET responses is recommended by the plugin's rate-limits reference in Anthropic's knowledge-work-plugins repository as a way to stay within Zoom's limits, and the function that implements it there is named `cachedGet`.